On a staging copy of an astronomy club's portal, the Claude login control appears as an ordinary text link with a small logo, lacking its border and padding. The developer copied only the HTML. The Claude Platform OAuth button samples need the Claude button CSS too, whose `<style>` block goes in the page's `<head>`. The HTML pattern is the same for the sign-in button and the Linked billing button: an `<a>` element with `class="claude-button"` and an `href`, holding the inline `<svg>` logo first and the words second.

```html
<a class="claude-button" href="/auth/claude">
  <svg xmlns="http://www.w3.org/2000/svg" viewBox="0 0 24 24" width="20" height="20" aria-hidden="true">
    <!-- logo <path> from Anthropic's sample -->
  </svg>
  Sign in with Claude
</a>
```

Claude Platform OAuth is a Beta Service; it can change and might not suit production use.